**Worked example: a session with an etoro account connected to Claude**

An etoro customer finds the etoro listing on the Claude marketplace, headed by the line "Where Our Collective Intelligence Meets Your Claude." The listing presents etoro's official connector, whose purpose is to connect an etoro account to Claude for exploring markets by conversation. It offers an "Add to Claude" link and names three tools that come with the connector: `execute-read`, `get-all-routes` and `get-route-spec`.

With the account connected, the customer begins close to home and asks, "What are my open positions, and what is my balance?" Positions, balances and the portfolio are subjects that the connector covers.

Next comes a market question: "What is the live price of this ETF, and what were its historical prices?" Both live and past prices are in scope, and the same question could be asked about a stock, a crypto asset or a commodity. The customer follows up by asking how Popular Investors are positioned, which the connector also supports.

The last message is an instruction: "Close my position in that ETF." Here the connector stops, because it is read-only and is unable to place, close, copy or transfer. Claude sends the customer to etoro, on the app or the web, to review and confirm the trade there.